**Glossary for Sign in with Claude app owners**

These terms come up when you configure an OAuth app in the Claude Console for Sign in with Claude, currently a Beta Service whose behavior can change.

**App's domain.** The hostname of the app's homepage, minus a leading `www.`. When the homepage is `https://www.example.com`, the app's domain is `example.com`.

**Organization-only app.** An app whose **Who can link** setting, on the **Settings** tab, names your Claude Console organization. It goes live without a review, and nobody outside the organization can sign in. If a later change is reviewed, members keep signing in meanwhile. Opening the app to other people afterward can lock members out until Anthropic approves it.

**Proven domain.** A domain that you've shown you control by adding a DNS TXT record. The proof applies to the domain itself and to its subdomains, so `auth.example.com` is covered by `example.com`. Once proven, a domain remains so.

**Redirect URI.** The address that the browser returns to after sign-in. On a live app, you can add one without starting a review when it's under the same proven domain as the homepage or as a redirect URI that is already registered. The new URI and the homepage both need to be on a proven domain for that addition.

**Test users.** The people who can sign in while a new app is in testing, identified by their Claude account email addresses. The list has room for 10 at most, and the person who created the app is a test user from the start.